**Q: My pull request had no tests and touched a file with an old bug, yet `/code-review` mentioned neither. What does it leave out on purpose?**

Both cases are on the false-positive list of the `/code-review` command in the code-review plugin (anthropics/claude-plugins-official), which applies during review and validation. The command says not to flag pre-existing issues, which covers the old bug. General code quality concerns, such as lack of test coverage or general security issues, are left out unless CLAUDE.md, the repository's guideline file, explicitly requires them. Also on the list are things that appear to be bugs but are actually correct, pedantic nitpicks a senior engineer would not flag, and issues a linter will catch (the linter is not to be run to verify). The last item is issues mentioned in CLAUDE.md but explicitly silenced in the code, for example by a lint ignore comment.